**I teach history. Did the Check for understanding skill in Claude for Teachers cover every subject when it launched?**

No, Anthropic listed it as available for math at launch when it announced the skill on August 28, 2026. Check for understanding is a Claude for Teachers teaching skill that builds short checks aligned to academic standards. The checks surface what students are thinking so that the teacher knows what to teach next. It is one of two skills co-developed with Learning Commons, the other being Lesson preparation.